**Q: Tests pass. What comes next in the Claude Code test-driven development example in Anthropic's "Scaling agentic coding across your organization"?**

Step 5 comes next, titled "Refactor and enhance with Claude Code". With the user authentication system's tests passing, the developer in the guide's appendix sends Claude Code this prompt:

```
claude-code --task "Review the authentication system for security improvements, add rate limiting for login attempts, and enhance error handling. Maintain all existing test compatibility"
```

The prompt requests three pieces of work: a review for security improvements, rate limiting on login attempts, and better error handling. It also sets one constraint, which is that the changes must stay compatible with all the existing tests.